Swapping only the model name in a Claude API request that never specifies effort also changes the effort level applied. Moving from Claude Sonnet 5.5 to Claude Sonnet 5.6 takes such a request from `high` to `medium`, because those are the two models' defaults. The change matters since this parameter guides how much the model chooses to think in adaptive thinking mode, and with it the depth of thinking, the latency and the cost. A developer can choose an effort level for each workload.